**Support reply: which tool calls must an application answer in Claude Managed Agents?**

*The question.* "Our ticket-triage agent on Claude Managed Agents runs in a `cloud` environment. It uses the prebuilt toolset, two MCP servers, and a tool we wrote that looks up orders. Which of these does our backend have to execute?"

*The reply.* Only the order lookup. The executor of a call follows from the type of tool.

The prebuilt Claude Agent tools, `agent_toolset_20260401`, are run by Anthropic. One exception applies if you later switch to a `self_hosted` environment: the file and bash tools are then run by your own worker.

Your MCP servers are reached through `mcp_toolset`, the tool type that exposes the capabilities of connected MCP servers to the agent. Anthropic's orchestration layer runs those calls. Your part is granting access, which the toolset does per server, so each of your two servers is granted individually.

The order lookup is a custom tool, meaning that your application handles the call and returns the result. The exchange goes in this order:

1. The agent emits an `agent.custom_tool_use` event.
2. Your application reads `evaluated_permission` on that event.
3. If the call is allowed, your application performs the lookup and sends back a `user.custom_tool_result` event.

Step 2 comes before any execution. Receiving `agent.custom_tool_use` is not the condition for running the tool; the `evaluated_permission` check is.